Ahead of election night, a local newsroom's headline-suggestion tool needs more throughput. An editor-developer opens the Claude Console for Claude Platform on AWS, reads the current ceilings without trouble, and finds nothing to click to ask for more.

The **Rate limits** page treats viewing and requesting differently. Viewing the limits bypasses IAM action checks, which is why the numbers appear. **Request higher limits** is checked by IAM, and three things govern it:

1. `ListAccountRateLimitIncreaseRequests` authorizes seeing the button.
2. `CreateAccountRateLimitIncreaseRequest` authorizes sending a request.
3. The button also needs the Claude Console Admin role, so the Developer role is not enough.

An administrator grants both `aws-external-anthropic` actions with `Resource: "*"`, since they are account-scoped and a workspace ARN does not grant them. The person making the request then signs in with the Admin role.